**Q: Do download notices get suppressed in the same places as the tab footer?**

They don't; the two follow separate rules. In the Claude API's browser use tool (`browser_toolset_20260801`), both are text the API renders from your `browser_state` block: download lines from `state_changes`, and the Tab Context footer from `tabs`.

Download lines show up on every kind of member result, `zoom` and tab-management results (`new_tab`, `switch_tab`, `close_tab`, `list_tabs`) included. The footer is narrower: a `zoom` result never receives one, block or no block.

Order is fixed too. The result's text comes first, then a blank line, then one line per download entry in the sequence you listed them, and any footer follows those lines.